A token bill depends on which model processed the tokens, since Claude models differ in price. If one frontier model handles every step of an application, every token is charged at that model's rate. Claude Platform developers can add a lower-cost Claude model, keep the frontier model in the design, and let the cheaper one account for the majority of tokens. Nothing restricts an application to one model. This pairing is called a multimodel strategy.